A loan operations manager keeps fielding calls from applicants who have waited weeks for a decision. She wonders whether any firms in her industry have actually shortened that wait with automation, and what else they have gained.

According to Anthropic's financial services guide to building autonomous AI agents, teams using AI agents are already turning such pain points into competitive advantages. The guide points to financial services leaders like Verisk and NBIM and lists three results: helping millions of customers at once, catching fraud before it happens, and turning weeks-long loan processes into same-day approvals. The third result speaks directly to her backlog. When she raises it with her director, she should present it as Anthropic's claim about leaders like Verisk and NBIM as a group, since that statement does not assign each result to a particular company.